No background indexing of a lawyer's drive takes place, and a local folder stays unread until the user explicitly grants access to it from within the application. Grants apply per user, following the file-permission approach that modern macOS and Windows desktop applications take. Anthropic's Claude for legal adoption roadmap gives this as its account of how local files are reached by Claude Cowork, the company's desktop application.